**When an eval shows that your skill isn't being picked**

If Claude passes over your plugin's skill when a request is worded naturally, the part to adjust is the skill's `description`. In a Claude Code plugin eval, the problem shows two signs. The plugin's contribution to the score, printed as `Δ`, sits near zero, and the grader that checks whether the skill was called, `tool_used: Skill`, fails. No other result comes up as often on a first run of `claude plugin eval`. After editing the description, rerun `claude plugin eval .` and set the new scores beside the old ones.